When HIPAA readiness is a requirement for an application, the developer has to know whether the Claude interface underneath it is eligible. For direct prompting of Claude models, the answer is yes. Requests that go to `/v1/messages` are HIPAA eligible, and that endpoint belongs to the Messages API. A requirement for HIPAA readiness therefore does not rule out building on the Messages API.